**Can an agent allow some hosts and block others?**

Permitting hosts and forbidding hosts can be mixed across an agent's two web tools in Claude Managed Agents (beta header `managed-agents-2026-04-01`), but never on the same tool entry. Each tool carries its own list, so these Python `configs` entries are valid together:

```python
"configs": [
    {"name": "web_search", "allowed_domains": ["arxiv.org"]},
    {"name": "web_fetch", "blocked_domains": ["ads.example.com"]},
]
```

Putting both fields on a single entry produces a 400 `invalid_request_error` whose text includes `Only one of allowed_domains or blocked_domains may be set.`